Claude Code Action, the GitHub action published as `anthropics/claude-code-action`, supports three cloud providers besides the direct Anthropic API: Amazon Bedrock, Google Vertex AI and Microsoft Foundry. Its cloud providers documentation notes that these three use OIDC (OpenID Connect) authentication exclusively. The `anthropic_api_key` input appears only in the example for the direct Anthropic API, which is the default method.